**Q: I'm new to this project and have changed a few lines in my checkout of anthropics/anthropic-cli. How can I try the tool with my changes?**

Use the `scripts/run` script. It builds `ant`, the Claude Platform CLI, from source and then runs it, so one command covers both steps. The repository's CONTRIBUTING.md file gives this example:

```sh
$ ./scripts/run messages create --help
```

Here the words after the script name, `messages create --help`, are the command you want the freshly built CLI to execute. That makes `scripts/run` the way to run the CLI locally from the code in your anthropics/anthropic-cli checkout.